Adspirer Search Ads, a Claude marketplace plugin that acts as a paid search agent for Google Ads and Microsoft Advertising (Bing Ads), includes the tools `google_analytics`, `google_search_console` and `google_tag_manager`. Its tool list also contains `competitor_ads_research`, `audit_conversion_tracking` and `get_campaign_performance`. Competitor ads research and conversion tracking audits are both among the jobs that the plugin's listing describes.